# Self-test: which prefixes does each Claude model take on Amazon Bedrock?

On Bedrock's `bedrock-runtime` endpoint, an inference profile ID is a routing prefix (`global`, `us`, `eu`, `jp` or `au`), a period and a base model ID. The answers follow Anthropic's prefix table; AWS can add prefixes later.

**1. Is `jp.anthropic.claude-opus-5` listed?**
No. Claude Opus 5 takes `global`, `us`, `eu` and `au`. Claude Opus 4.6 (`anthropic.claude-opus-4-6-v1`) and Claude Sonnet 5 (`anthropic.claude-sonnet-5`) also lack only `jp`.

**2. Which model has no `global` prefix?**
The deprecated Claude Opus 4.1 (`anthropic.claude-opus-4-1-20250805-v1:0`), which takes `us` alone.

**3. Does `eu` work for both Claude Fable 5.2 and Claude Fable 5.1?**
Only for the first. Fable 5.2 (`anthropic.claude-fable-5-2`) takes `global`, `us` and `eu`, as do the limited-availability Claude Mythos 5.2 (`anthropic.claude-mythos-5-2`) and the deprecated Claude Opus 4.5 (`anthropic.claude-opus-4-5-20251101-v1:0`). None of the three takes `jp` or `au`.

**4. Name the five models limited to `global` and `us`.**
- Claude Opus 5.6, `anthropic.claude-opus-5-6`
- Claude Sonnet 5.6, `anthropic.claude-sonnet-5-6`
- Claude Fable 5.1, `anthropic.claude-fable-5-1`
- Claude Fable 5, `anthropic.claude-fable-5`
- Claude Mythos 5.1 (limited availability), `anthropic.claude-mythos-5-1`

**5. Which eight models accept every prefix?**
- Opus 5.5, `anthropic.claude-opus-5-5`
- Opus 4.8, `anthropic.claude-opus-4-8`
- Opus 4.7, `anthropic.claude-opus-4-7`
- Sonnet 5.5, `anthropic.claude-sonnet-5-5`
- Sonnet 4.6, `anthropic.claude-sonnet-4-6`
- Sonnet 4.5 (deprecated), `anthropic.claude-sonnet-4-5-20250929-v1:0`
- Haiku 5.5, `anthropic.claude-haiku-5-5`
- Haiku 4.5, `anthropic.claude-haiku-4-5-20251001-v1:0`

**6. Does a higher version number mean more prefixes?**
It does not. Claude Sonnet 5.5 takes five, while Claude Sonnet 5.6 takes two.